**`request_host` and `status` in the proxy log**

`request_host` and `status` are the fields to read in a `request completed` line from `mcp-proxy`, the proxy of a Claude Enterprise MCP tunnel stack. `request_host` lets you find the line for your connector by its hostname, and `status` holds the MCP server's response code. On Kubernetes, fetch the lines no later than 2 minutes after the test tool call:

```bash
kubectl -n mcp-tunnel logs -l app.kubernetes.io/component=gateway \
  -c mcp-proxy --prefix --tail=-1 --since=2m | grep "request completed"
```